An aquarium-care app has Claude keep notes on each tank. The developer's code already fetches the requested note from storage, but its first draft pastes the text into an ordinary chat message, with nothing tying the answer to the request.

The Claude API memory tool uses the standard tool-use loop. Claude sends a `tool_use` block with an `id`, the application runs the operation against storage it controls, and the outcome goes back in a `tool_result` block:

```json
{
  "type": "tool_result",
  "tool_use_id": "toolu_01C4D5E6F7G8H9I0J1K2L3M4",
  "content": "..."
}
```

The `tool_use_id` value is copied from the `id` of the `tool_use` block being answered. Here, Claude's request carried `"id": "toolu_01C4D5E6F7G8H9I0J1K2L3M4"`. The `content` field holds the result, such as a directory listing or a file's text. The application then sends the conversation back so Claude can continue.